**Q: I found Anthropic's cwc-workshops repo on GitHub. If I improve the model-picking workshop, I can send a pull request and they'll merge it, right?**

No. The materials in anthropics/cwc-workshops are marked "Not maintained and not accepting contributions," and that applies to the model-picking workshop too. That workshop is called "Picking the Right Model," it belongs to the Code with Claude conference, and its files sit in the repository's `rightmodel/` folder. Anthropic PBC holds the 2026 copyright and publishes the materials under the Apache-2.0 license, which appears as an SPDX identifier at the top of the README:

```
<!-- SPDX-License-Identifier: Apache-2.0 -->
```